**No SDK on this box, just a shell. What's the curl command to pull a dream from Anthropic's API?**

Put the dream's ID (it looks like `drm_...`) in `DREAM_ID` and your key in `ANTHROPIC_API_KEY`, then run:

```bash
curl https://api.anthropic.com/v1/dreams/$DREAM_ID \
    -H 'anthropic-version: 2026-10-21' \
    -H 'anthropic-beta: dreaming-2026-04-21' \
    -H "Authorization: Bearer $ANTHROPIC_API_KEY"
```

This calls the Claude API's Get a Dream endpoint, `GET /v1/dreams/{dream_id}`. The key travels as a bearer token in the `Authorization` header, and `dreaming-2026-04-21` is the beta value. A 200 response contains the `BetaDream` object for that dream, the asynchronous job that reorganizes a memory store, including its status, outputs and token usage. The Dreams API is a research preview, so its shapes can change without the stable-endpoint deprecation period.